A developer at a logistics firm has been asked to build an assistant that writes decision memos for executives. Before writing any code, she wants to see what a finished memo from such an agent looks like.

The GitHub repository anthropics/claude-cookbooks has one. Among its recipes for the Claude Agent SDK, the chief of staff agent's folder holds a sample output report at this path:

```
claude_agent_sdk/chief_of_staff_agent/output_reports/hiring_decision.md
```

The report is titled "Budget Impact Analysis: Hiring 3 Senior Engineers". It is dated December 4, 2024, and is marked as prepared by the Chief of Staff of TechStart Inc. That company is made up, as are all the figures, including the $10M in cash and the headcount of 53. She can clone the repository with `git clone https://github.com/anthropics/claude-cookbooks.git` and read the file as an example of format, treating the numbers only as sample data.